`--debug` makes `ant`, the Claude API's command-line interface, show the HTTP exchange behind a command exactly as it happened. Four things are printed: the request headers, the request body, the response headers and the response body. All of it goes to stderr (standard error), and API keys are redacted in the printout. The flag is meant for the moment when a command does something unexpected and the real traffic needs inspecting.

```bash
ant --debug models list
```